Hooks in the Claude Agent SDK for Python are callbacks that fire automatically on SDK lifecycle events such as `UserPromptSubmit`, `PreToolUse`, `PostToolUse` and `Stop`. The model doesn't know a hook exists. That sets hooks apart from tools, which appear in the model's tool list and run when the model chooses to call them. Tools suit capabilities the agent needs, while hooks suit guardrails, context injection, audit logging and blocking dangerous operations.